**Q: If I ask Claude to differentiate a math lesson and don't say which levels I want, does it just guess?**

Not without asking first. Rule R8 (Scope and defaults) in the math reference file of the `k12-lesson-differentiation` skill, in the GitHub repository anthropics/k12-teacher-skills, tells Claude to ask one combined question when tier scope is not specified:

> "I'll differentiate this into below / at / above grade-level tiers — are those the right three? And any specific learner needs I should know about? If not, I'll apply UDL defaults (sentence stems and vocabulary support across all tiers)."

That single question confirms the three tiers, checks for specific learner needs, and tells the teacher that UDL (Universal Design for Learning) defaults will apply if no needs are named.